A company that serves Claude to customers through AWS or Google Cloud can keep their safety data in its own bucket or theirs, as can a company on the Claude API. On AWS, both Claude Platform on AWS and Amazon Bedrock (bedrock-runtime) are covered. On Google Cloud, coverage includes Claude Models on Google Cloud (Anthropic managed) and Claude Models on Google Cloud (Google managed). All five carry beta availability for offering Enterprise Frontier Safeguards (EFS) to customers.